# Persisting a Claude Code gateway configuration in a settings file

An LLM gateway is a proxy that an organization runs between Claude Code and the model provider. Claude Code finds the gateway through a base URL variable and a credential variable. Shell exports of those variables last for one terminal session. To keep the configuration across sessions and apply it to background agents, place the variables in the `env` block of a Claude Code settings file:

```json
{
  "env": {
    "ANTHROPIC_BASE_URL": "https://llm-gateway.example.com",
    "ANTHROPIC_AUTH_TOKEN": "sk-gateway-key"
  }
}
```

Two files suit this block, and its shape is identical in both. They differ in scope.

The user file, `~/.claude/settings.json`, covers all of your projects. Windows users find it at `%USERPROFILE%\.claude\settings.json`.

The local project file, `.claude/settings.local.json`, covers a single project. Whenever Claude Code itself saves a setting there, it adds the file to your global gitignore. That protection is absent if you create the file by hand or have Claude write it, so in those cases add it to your gitignore first to avoid committing the credential by accident.

A third file, the project's `.claude/settings.json`, is the wrong place for a credential. It is committed, and everyone who clones the repository receives it.

Shell exports and settings files can coexist. If both define the same variable, Claude Code uses the value from the settings file's `env` block. The `/status` command reports the base URL and the credential source that the session ended up with.